**Can old turns in a thread be overwritten with a recap?**

They can't. If a conversation on a Claude API message thread (beta) has grown long, compacting it means beginning another thread from a summary. You can produce that summary in your own code and pass it as a normal message in a create request, remembering to include `system` and `tools` again. This route adds no extra beta header and is open wherever threads run, on any supported model or platform. The restriction comes from how the stored conversation works: a message thread is append-only.